A team runs a long data-cleaning agent on Claude Fable 5.1 and repeats a short instruction after each tool call. They worry that a hundred leftover copies will swell the input bill, so someone proposes pruning the old ones.

Pruning is unnecessary if each instruction is a `role: "system"` message in `messages` with `clear_at: "next_user_message"`, a Claude API feature under the beta `mid-conversation-system-clear-at-2026-08-21`.

```json
{"role": "system", "content": "Report how many rows changed.", "clear_at": "next_user_message"}
```

Such a message renders for one turn. Afterward it sits in the transcript cleared and costs no input tokens. It still counts as part of the prompt prefix, the leading portion of the request that prompt caching matches exactly. The old copies should therefore be resent where they were, because deleting one is a history edit and the cache misses from there. The beta covers the same models and platforms as mid-conversation system messages.